**Any concrete case of a non-coder writing a successful agent skill?**

Vercel's Chief of Software, Andrew Qu, gave one when talking to Anthropic about skills.sh, the registry he built for finding and installing agent skills. He said some of his favorite skills came from a marketer who had never written a line of code until he got his hands on Claude Code. That marketer then wrote a skill covering everything he knows about marketing: SEO, audits, backlinks, and when to look for what. At the time of the interview, Qu said, the marketer had a couple of skills in the top 100 on skills.sh. Qu also described him as one of the few authors who isn't a developer-tools or framework person.